`node.js-chatbot` is Zoom's Node.js chatbot library, listed under Team Chat & Chatbots in the official repository list of the partner-built Zoom plugin in Anthropic's `knowledge-work-plugins` repository. That table has three more repositories for building Zoom Team Chat chatbots. `node.js-chatbot-cli` is a chatbot CLI (command-line) tool, `chatbot-nodejs-quickstart` is a Node.js chatbot quickstart, and `chatbot-python-sample` is a Python chatbot with threading.